# How to review what Claude Tag has saved to memory

Claude Tag keeps memory files, which hold what Claude has saved for a scope. A scope here is either a workspace or a channel that has memory of its own. Two routes lead to these files.

## Route 1: the Memory tab of the Activity page

This route requires the Owner role, because the Activity page opens only for Owners of the Claude organization.

1. Go to `claude.ai/admin-settings/claude-tag/audit`. Alternatively, select **Claude Tag** in the admin settings sidebar, then select **Activity** under it.
2. Of the three tabs (**Scheduled work**, **Memory** and **Network events**), choose **Memory**.
3. Read the memory files of the workspace or channel that you are reviewing.
4. If an entry is wrong or unwanted, edit or delete it. Owners can do both on this tab.

## Route 2: the workspace's or channel's own page

1. Open the **Channels** tab under **Claude's access**.
2. Open the page of the workspace, or of the channel.
3. Open the **⋯** menu on that page.
4. Choose **View memory files**, if the menu lists it.

The second route applies to a channel only when that channel has memory of its own, and the menu item isn't always listed.

## Who can look

The Owner restriction belongs to the Activity page alone. Claude Tag's other audit trails, including the memory files of a workspace or channel, are visible to anyone with access to the surface on which they appear.